The chief operating officer of a mid-sized company has a pilot running in one department and asks whether such tools ever spread past a single team. Anthropic's case study of the trading firm Jane Street describes a case where they did. According to it, AI adoption accelerated across Jane Street with each successive model generation, following the step-change the firm saw on adopting Claude 3.7 Sonnet. Teams built AI into their daily work in three named areas: research, engineering and design. The case study states that Claude is now deployed nearly wall-to-wall across the organization. The qualifier is "nearly," so the claim is broad coverage and not every last team.